A weather app's test suite expects Claude's tool input to contain the exact text `"Zürich"`. The team switches its Claude API requests to a newer model, and the assertion begins to fail. One explanation to check first is that the serialized input spells the city with an escape sequence. The cause in that case is the JSON escaping difference between model versions, which covers Unicode characters and forward slashes. Comparing parsed values, as this JavaScript does, avoids the failure.

```javascript
const raw = '{"city": "Z\\u00fcrich"}';

raw.includes("Zürich");            // false
JSON.parse(raw).city === "Zürich"; // true
```